**Unwanted calls still need a reply after an interrupt**

Ignoring a tool call is the wrong way to cancel it in Claude Managed Agents (beta). Following `user.interrupt`, threads of a workflow run (an execution of an agent-written workflow) might still be waiting on your client, so reply to each call. An allowed custom tool call takes a result with explanatory text in `content` and `is_error` set to `true`. A call awaiting confirmation takes a denial, shown here in Python with `event` as the waiting call:

```python
client.beta.sessions.events.send(
    session_id,
    events=[
        {
            "type": "user.tool_confirmation",
            "tool_use_id": event.id,
            "result": "deny",
        },
    ],
)
```